Felix is a freelance video producer whose client, a bike shop, asked him to check what Claude can do with finished ads once its streaming TV account is connected. The shop's owner also wants to know what exists for numbers, locations and help questions.

The account is on Vibe.co, a self-serve streaming TV platform, whose Claude marketplace listing names each tool (a callable action) in the connection. Four deal with creatives, meaning the ads: `prepare_creative_upload`, `upload_creative`, `list_creatives` and `get_creative_details`. These answer Felix's part, since the connection lets Claude upload video creatives.

The owner's questions fall among the connection's other tools, which include `query_metrics`, `get_activity_log`, `get_business_rules`, `list_tv_inventory`, `search_locations` and `search_help_center`. Vibe.co describes matching abilities: seeing spend and conversions, browsing TV inventory, searching locations and getting answers from the Vibe help center.